**`has_more`, `first_id` and `last_id` beside `next_page`**

`has_more`, `first_id` and `last_id` are the pagination fields of the Files API's beta-era list response. They still appear, alongside `next_page`, when `GET /v1/files` is called with `anthropic-beta: managed-agents-2026-04-01` and without `files-api-2025-04-14`. In other respects such requests receive the stable shapes. Later Managed Agents beta versions get the plain shape, `{ data, next_page }`.